**Q: Live MCP tunnel, Claude Enterprise, Helm, traffic moved to a forward proxy. Which `values.yaml` edits remain for egress?**

If the forward proxy was added under `networkPolicy.egress.mcpServers`, three steps remain, in this order:

1. Set `networkPolicy.egress.anthropic` to the forward proxy's IP ranges and port.
2. Delete the forward proxy from `networkPolicy.egress.mcpServers`, and delete nothing else from that value.
3. Apply the change to the running tunnel stack.

Together they remove the pods' direct route to Anthropic. Hold off until the tunnel client's `doctor` command, which reports how the client reaches Anthropic, confirms on every pod that it goes through the forward proxy. A pod whose tunnel client doesn't have the proxy's address is still connecting directly, and it will drop its connection once the policy closes that route.